**Q: We trimmed our system prompt and tool list to save tokens on the Claude API. Can we deploy that to every session at once, including conversations already underway?**

Apply it to new conversations only, if your harness can tell them apart. Any change to `system` or `tools` costs a conversation in flight something. First, its prompt cache restarts. Second, on Claude models that run the preserved-thinking check, which compares the conversation as sent to detect edits to earlier content, the thinking blocks in its history become invalid. Anthropic's Preserved thinking documentation page lists those models. When the harness cannot limit the rollout to new conversations, write down both consequences so that whoever approves the deployment knows what running sessions will pay.